**`UIStateTemplate<T>` in the Claude Agent SDK email agent demo**

`UIStateTemplate<T>` is the TypeScript interface that declares a type of UI state, meaning persistent structured data, in the undated UI State and Components Specification proposed for the Claude Agent SDK email agent demo. It requires `id`, `name` and `initialState`, whose type is the generic parameter `T` (default `unknown`). The `description` field is optional. Each state file exports its template as `config`. The interface is part of a proposal whose implementation checklist is unchecked.

```typescript
interface UIStateTemplate<T = unknown> {
  id: string;
  name: string;
  description?: string;
  initialState: T;
}
```